**We want @Claude to read our GitHub repos from any channel but push or merge from only a few. Am I right that this calls for two identity profiles?**

That's right, and it matches the best practices in the `config-guide` skill of Anthropic's claude-tag-troubleshoot plugin for Claude Code, which call for separate profiles for read-only and read/write access. The first profile gets read-only GitHub permissions and broad network rules, and you bind it at org scope so that every @Claude session can read. The second profile carries write permissions. Bind that one only to the specific agent scopes, meaning the channels, where Claude should be allowed to push or merge.